**After my connection dropped and came back, my `canUseTool` callback got asked about a permission request it had already seen. Why the repeat, and do I need to fetch pending requests myself?**

You don't fetch them. The TypeScript Agent SDK reads the `pending_permission_requests` array on a successful `initialize` response, which lists the permission requests the Claude Code process hasn't resolved yet, and hands each entry to your `canUseTool` callback. This is the same redelivery that `reinitialize()` triggers after a transport gap.

The repeat is expected: an entry can be a request your callback already received before the connection dropped. Write the callback so that it handles a repeated request ID idempotently.